**Self-test: Claude's client-implemented tools and strict tool use**

Decide whether each statement is true. "All five platforms" means the Claude API, Claude Platform on AWS, Amazon Bedrock, Google Cloud Vertex AI and Microsoft Foundry.

**1. The bash, text editor and memory tools are missing from Bedrock.** False. These client-implemented tools are generally available (GA) on all five platforms, alongside core features such as messages, streaming, tool use, PDF input and citations.

**2. Computer use always needs a beta header.** False. Computer use is GA on all five platforms, and `computer_toolset_20260801` takes no beta header. The versions in beta, on every platform, are `computer_20251124` and older.

**3. Claude Opus 5.5 accepts `computer_20251124` on the Claude API.** False. On the Claude API and Google Cloud, Claude Opus 5.5 and Claude Sonnet 5.5 accept only the toolset. Both still accept `computer_20251124` on Bedrock, and Claude Sonnet 5.5 rejects `computer_20250124` everywhere.

**4. The Bedrock allowance carries forward to Claude Opus 5.6.** False. Claude Opus 5.6 and Claude Sonnet 5.6 reject the earlier tools, so they need `computer_toolset_20260801` on Bedrock too.

**5. Claude Fable 5.2 can use `computer_20251124` somewhere.** True, on Bedrock only. Claude Fable 5.2 and Claude Mythos 5.2 reject that version on every other platform, reject `computer_20250124` everywhere, and take the toolset wherever computer use is offered.

**6. Strict tool use is open to every model in every organization.** False. Structured outputs and strict tool use are GA on all five platforms, but Claude Fable and Claude Mythos models do not have them in a CMEK organization.